**Am I right that the chatbot client and the Team Chat client in Zoom's Rivet two-client example use the same credentials?**

That's right. In the multi-client example from the Zoom plugin's rivet-sdk skill, `ChatbotClient` and `TeamChatClient` are both built from the same three environment variables. `clientId` is read from `RIVET_CLIENT_ID`, `clientSecret` from `RIVET_CLIENT_SECRET`, and `webhooksSecretToken` from `RIVET_WEBHOOK_SECRET_TOKEN`. These three lines appear unchanged in both constructor calls:

```javascript
clientId: process.env.RIVET_CLIENT_ID,
clientSecret: process.env.RIVET_CLIENT_SECRET,
webhooksSecretToken: process.env.RIVET_WEBHOOK_SECRET_TOKEN,
```

The two clients differ in their ports and in the `installerOptions` that only the Team Chat client receives.